**Q: I'm new to the Claude Agent SDK and keep seeing "agent," "subagent," and "workflow." What is each one, in simple terms?**

These are three ways to get a multi-step task done.

- A **single agent** is one agent that works through the task step by step.
- **Subagents** are workers that a lead agent spawns to take on pieces of the task.
- A **dynamic workflow** is a script that the Claude Code runtime executes. Claude writes it in JavaScript for your task and passes it to the `Workflow` tool.

The terms overlap in one place: a dynamic workflow also spawns subagents, but the script launches them instead of a lead agent. Workflows require Claude Code v2.1.154 or later, bundled in the Python `claude-agent-sdk` 0.2.90 and up.